Customers of a genealogy service order family-history books, which a Java job drafts overnight on Claude Opus 5.6, a few chapters per request. A developer there has heard that bulk jobs can return up to 300,000 tokens in one answer and plans to stop splitting the books.

The option in question is the `output-300k-2026-03-24` beta for the Message Batches API, the asynchronous route for Messages API requests. It lifts the cap on `max_tokens`, the limit on a response's length, to 300,000, but only on models that support it. Claude Opus 5.6 is not among them, and neither is Claude Sonnet 5.6, so switching between those two changes nothing here.

The team can keep its chapter-sized requests on `claude-opus-5-6`, or move the job to a supported model. In the Claude Java SDK, the second path means `client.beta().messages().batches()` with `.addBeta("output-300k-2026-03-24")` on the outer `BatchCreateParams` builder.